The Number Management reference in the Zoom plugin for Claude (`skills/rest-api/references/number-management.md` in `anthropics/knowledge-work-plugins`) carries a note about OAuth scopes. It says scope names are defined per operation and frequently use granular names. Its instruction to developers is to check the Zoom API Hub page of the operation for the exact scopes before implementation.